Nesting is how Claude API spans get connected to an application's own OpenTelemetry traces. A span is a timed record of one operation, and one span can contain another. When application code calls the Anthropic SDK from inside one of its own spans, that span contains the SDK span, and the SDK span in turn contains the API span. In Go, the SDK also needs a registered propagator, since API spans cannot join the trace without the `traceparent` header:

```go
otel.SetTextMapPropagator(propagation.TraceContext{})
```